**How `CommandHandler` obtains and uses the Zoom command channel**

`CommandHandler`, the C++ wrapper in the partner-built Zoom plugin's Linux Video SDK example (Anthropic's knowledge-work-plugins repository), starts with its `IZoomVideoSDKCmdChannel*` member set to `nullptr`. On the first send it fetches the pointer from `IZoomVideoSDK::getCmdChannel()` and returns `false` if the result is still null. It returns `true` only when `sendCommand()` yields `ZoomVideoSDKErrors_Success`, as `SendToAll` shows:

```cpp
if (!m_cmdChannel) {
    m_cmdChannel = m_sdk->getCmdChannel();
}

if (!m_cmdChannel) {
    printf("[CMD] Command channel not available\n");
    return false;
}

ZoomVideoSDKErrors err = m_cmdChannel->sendCommand(nullptr, command.c_str());
if (err == ZoomVideoSDKErrors_Success) {
    printf("[CMD] Sent to all: %s\n", command.c_str());
    return true;
}
```